**Session `id` and message `id`: two levels of deduplication**

`id` removes duplicates at two levels when you poll Claude Compliance API remote sessions with `order_by=updated_at` (Claude Enterprise). For sessions, keep the latest entry per `id`, since overlapping runs repeat sessions and a single run can repeat one that is active during it. For messages, fetch the repeated session's transcript again, even if `updated_at` hasn't changed, and deduplicate its messages on their `id`.